**Q:** Need a cheat sheet. Claude Go SDK, beta batches, type names for create, poll and results?

**A:** Batches that need a beta feature on the Message Batches API run through `client.Beta.Messages.Batches`, and each type is the ordinary name with `Beta` in front. The set includes these:

| Stage | Beta type |
|---|---|
| Creating the batch | `BetaMessageBatchNewParams` |
| One request in the batch | `BetaMessageBatchNewParamsRequest` |
| That request's parameters | `BetaMessageBatchNewParamsRequestParams` |
| Polling | `BetaMessageBatchGetParams` |
| Fetching results | `BetaMessageBatchResultsParams` |
| A successful result | `BetaMessageBatchSucceededResult` |

Two of them differ from their non-beta versions in content as well as name. `BetaMessageBatchNewParams` carries the `Betas` field, and the `Messages` inside `BetaMessageBatchNewParamsRequestParams` are `BetaMessageParam` values.